To get a macOS desktop alert from Claude Code, an `osascript` command has to be placed at the right depth in a settings file such as `~/.claude/settings.json`. The command sits in an object with `type` set to `command`. That object belongs to an inner `hooks` array, which sits beside a `matcher` in an entry. The entry goes in an array under the event name, here `Notification`, and the event name is a key of the outer `hooks` object.

```json
{"hooks": {"Notification": [{"matcher": "", "hooks": [{"type": "command", "command": "osascript -e 'display notification \"Claude Code needs your attention\" with title \"Claude Code\"'"}]}]}}
```